A veteran department head assumes that adding AI agents means learning an entirely new management style, and he asks where to begin.

Anthropic's article "Building effective human-agent teams" concludes that none of its patterns are new, at least not for humans. A strong north star (an ambitious goal that guides which work to do), clear roles, strong documentation, a shared bar for quality and room to learn from mistakes are healthy team habits known for decades. Agents make it even more important not to skip them. The article says the teams getting the most from their agents are the ones most intentional about applying these fundamentals. To start building multiplayer agents, its term for AI models that work with many different humans at the same time, it points readers to agent teams in Claude Code or to Claude Tag.